**How Mobile app restriction combines with custom roles**

The Mobile app restriction setting can be set for a whole Claude organization and, on Enterprise plans, also on custom roles. When the organization's option differs from the options in a user's custom roles, the most restrictive one applies. A role can add to the organization's restriction but can't loosen it. A single restricting role is enough to block a user.